Several Zoom API calls have to run in order for Diego's sales operations tool, and later calls depend on what earlier ones returned. He needs one runner that checks permissions first and keeps track of outcomes.

`executeAuthorizedChain(operations, accessToken)`, from the authorization-patterns reference of the partner-built `zoom-plugin` in anthropics/knowledge-work-plugins, is an example of such a runner for his own backend. It gets the token's OAuth scopes through the helper `getTokenInfo` and splits the scope string on spaces. `validateChainPermissions` then confirms that the token has every scope the operations require, and a failure throws before any step starts:

```javascript
const tokenInfo = await getTokenInfo(accessToken);
const tokenScopes = tokenInfo.scope.split(' ');

const validation = await validateChainPermissions(operations, tokenScopes);
if (!validation.valid) {
  throw new Error(validation.message);
}
```

Operations then run in sequence. Each `op.execute` receives the token and the accumulated results, and each step is recorded:

```javascript
const result = await op.execute(accessToken, results);
results.push({ name: op.name, success: true, data: result });
```